Usability testing, as described by the user-research skill in Anthropic's Design plugin (knowledge-work-plugins repository), is best for evaluating a specific design or flow. The skill puts its sample size at 5-8 participants and its duration at 1-2 weeks. It is one of six research methods that the skill compares by best use, sample size and time.